Neither the endpoints nor the Activity Feed of the Compliance API track scheduled tasks as such. There is no endpoint to list them, fetch a single one, or delete one. The Activity Feed, for its part, has no record of a user creating a task, editing it, or deleting it. What a Claude Enterprise organization does get is the remote session list, which returns cloud runs of Cowork scheduled tasks as sessions.